Claude Code self-hosted environments need an owning team. Anthropic advises planning for a platform, developer experience or developer productivity team to own setup and ongoing operation. The work includes building and maintaining the runner image and updating runners, the processes that pick up sessions. If on-demand mode is used, the team also runs the orchestrator, which starts and stops runners as sessions arrive and finish.